**Coming from browser work, my assumption is that unsubscribing from an event in the Zoom Apps SDK needs both the event's name and the handler. Correct?**

Yes. In the Zoom Apps SDK (`@zoom/appssdk`), registering and removing a listener each take two arguments, the event name and a handler function. The API reference in the zoom-apps-sdk skill of the Zoom plugin for Claude (GitHub repository anthropics/knowledge-work-plugins) demonstrates both with the `onMeeting` event:

```javascript
zoomSdk.addEventListener('onMeeting', (event) => { ... });
zoomSdk.removeEventListener('onMeeting', handler);
```

`addEventListener` receives a function that is given an `event` argument, while `removeEventListener` is shown with a variable named `handler`. The skill's `events.md` file holds the complete event reference.